A developer debugging a recipe-planning agent sets the log level to `debug` in the server's YAML configuration and restarts. The logs still show only warnings and errors, and he can't see why his edit is ignored.

A self-hosted Claude Managed Agents server resolves each setting in a fixed order. An environment variable overrides the settings file, and the file overrides the default. Every setting has a key in the file, and most settings also have a variable.

His key is `logging.level`, whose default is `info` and whose variable is `CMA_LOGGING__LEVEL`. A teammate had set that variable to `warn` and passed it to the server. The variable wins over his `debug` in the file, just as his `debug` would have won over the default. Once the variable no longer reaches the server, the file's value takes effect.